What do a budget tracker, a slide presentation and a first-week to-do list for new staff have in common? A management lecturer is hunting for one idea that ties these office artifacts together for her students.

Anthropic offered one in its analysis of Claude Cowork sessions from May 2026. The two top categories, business process and operations plus content creation and copywriting, made up roughly half of usage, and Anthropic called them "overwhelmingly connective in nature." It gave a reason for each artifact. Spreadsheets pull disparate data points into a context where they can be read, compared and tracked. Decks convey an idea or decision to a broader audience with varying levels of context. Onboarding checklists help a new hire tap into institutional knowledge. She can present this as Anthropic's own interpretation, from the article "How people are using Claude Cowork."